Writing a piece on app builders for non-programmers, a technology reporter needs to know which AI models turn one such platform's requests into working apps, and for how long they have done so. For Base44, the vibe-coding platform that lets anyone build full stack applications and websites, the answer is Claude. According to Anthropic's customer story of July 15, 2026, Claude models have powered Base44's app generation engine since it launched in early 2025. The reporter should keep two uses apart. Generating customers' apps is something earlier Claude models already did. Changing the core of Base44's own platform is work that Head of Product Yoav Orlev suggested those earlier models couldn't be trusted with, and that his team did hand to Claude Fable 5.